Breakout rooms are a host-controlled feature, according to the Component View breakout rooms reference in the partner-built Zoom plugin for Claude, found in Anthropic's knowledge-work-plugins repository. Under the heading "Reality Check", the reference says that even when the Meeting SDK UI supports breakout rooms, creating, opening or closing them programmatically often requires three things:

- the correct role, which is host or co-host
- breakout rooms enabled for the meeting
- supported APIs for the view type in use, either Client View (`ZoomMtg`) or Component View (`ZoomMtgEmbedded`)